`sandbox.excludedCommands` is one of two fallbacks for Git over SSH in Claude Code's Bash sandbox once the host, corporate proxy, SSH key and SSH agent checks have not helped. First remove the `sandbox.filesystem.allowRead` entries added for the key and `~/.ssh/config`. Then add these patterns to the list:

```json
["git fetch *", "git pull *", "git push *"]
```

Excluded Git commands run unsandboxed and can reach any host. Have Claude leave out `cd` and `git -C`, since either one can keep the command sandboxed. The other fallback is switching to an HTTPS remote in a terminal outside Claude Code.